**`plugins` and `plugin_marketplaces`**

`plugins` is the input of the Claude Code Base Action (`anthropics/claude-code-base-action@beta`) that lists Claude Code plugin names to install, separated by newlines. `plugin_marketplaces` is its companion and lists plugin marketplace Git URLs to install, also separated by newlines. The first holds names and the second holds URLs. Both inputs are optional, and both default to the empty string `''`.